**Q: Starting fresh with `claude-opus-5-6` for GUI automation. Which computer tool version?**

Use the computer toolset, `computer_toolset_20260801`. Claude Opus 5.6 needs it for computer use, and so does Claude Sonnet 5.6. On both models the earlier computer use tools, such as `computer_20251124`, return a 400.

```json
{"model": "claude-opus-5-6", "tools": [{"type": "computer_toolset_20260801"}]}
```

That fragment shows the whole tool declaration: one entry, without a `name` or display dimensions, and no beta header is needed.

Switching platforms offers no way around the rule. Amazon Bedrock still accepts `computer_20251124` for Claude Opus 5.5 and Claude Sonnet 5.5, but for the two 5.6 models the earlier tools return a 400 on Amazon Bedrock as well.